Open corrective actions are tracked on one page in the Claude for Manufacturing plugin, where the related NCR (nonconformance write-up) and 8D appear by reference. The skills `ncr-writeup` and `root-cause-capa` write that page, and its content comes from Chain 2 and from Chain 5's quality half. This is the plugin's Quality command-center page, a live dashboard named the Quality Register.